The Bitpanda Claude Plugin is an entry in the Claude plugin marketplace, where it carries the tagline "Build with Bitpanda". According to its listing, the plugin provides skills that enable Claude to do five things on Bitpanda: analyse a user's portfolio, monitor live crypto markets, query account data, track asset prices and evaluate trading performance.